In a recipe costing app, users upload an ingredient price sheet, and the developer attaches it to every request just in case. Many messages are simple questions that get answered without running any code. Sandbox time is accruing for those requests anyway.

This is expected for the Claude API's code execution tool under time-based billing. That billing applies when the request has neither `web_search_20260209` nor `web_fetch_20260209` (or later). If files are included, they are preloaded onto the container, the sandbox where code runs. Execution time is therefore billed even when the tool is never called.

The developer's estimates should count every request that carries files, keeping the 5-minute minimum in mind. Attaching the price sheet only to requests that need it avoids the preloading on the rest. The time draws on the organization's 1,550 free monthly hours before charges begin.